# Troubleshooting: errors that miss their handler in the TypeScript Claude SDK

**A `TypeError` appears partway through a stream.** The connection may have dropped mid-stream. The error you see depends on how the stream was started. With `stream: true`, a drop produces the runtime's own error, such as `TypeError`. With `client.messages.stream()`, it arrives as `AnthropicError`.

**An `APIError` check misses a broken stream.** `APIError` covers error responses, error events sent inside a stream, client timeouts, and connection failures before a response. A dropped stream is the exception and needs its own handling.

**Timeouts are logged as network failures.** `APIConnectionError` matches every connection failure that happens before a response arrives, and that includes a client timeout, where the SDK stopped waiting. Test for the narrower `APIConnectionTimeoutError` first.

**No class exists for a 402.** For a status without a dedicated class, catch `APIError` and compare its `status` property.

```typescript
function describe(err: unknown): string {
  if (err instanceof Anthropic.APIConnectionTimeoutError) return "client timeout";
  if (err instanceof Anthropic.APIConnectionError) return "connection failure";
  if (err instanceof Anthropic.APIError && err.status === 402) return "billing";
  return "other";
}
```

**A 504 or 529 lands in the general server-error branch.** `InternalServerError` catches every 5xx, such as 500, 504, and 529, so check the specific class earlier. The status classes are properties of `Anthropic`, and the Python SDK uses the same names in its `anthropic` package.

| Status | Class |
| --- | --- |
| 400 | `BadRequestError` |
| 401 | `AuthenticationError` |
| 403 | `PermissionDeniedError` |
| 404 | `NotFoundError` |
| 409 | `ConflictError` |
| 413 | `ContentTooLargeError` |
| 422 | `UnprocessableEntityError` |
| 429 | `RateLimitError` |
| 504 | `GatewayTimeoutError` |
| 529 | `OverloadedError` |